The beta header `files-api-2025-04-14` is no longer required, because the Claude Files API is out of beta. Python code now calls `client.files` directly and sends no beta header:

```python
import anthropic
from pathlib import Path

client = anthropic.Anthropic()
uploaded = client.files.upload(file=Path("report.pdf"))
```

One condition applies: this form works only with Anthropic Python SDK 0.124.0 or later. The Files API remains unavailable on Amazon Bedrock and Google Vertex AI.